**Q: Where did finding skills at a `/.well-known/skills` URL come from?**

According to Andrew Qu, Vercel's Chief of Software, the idea came from someone at Cloudflare. About a month after Vercel launched skills.sh, its registry of agent skills built on Anthropic's open Skills spec, that person published a spec for URL-based discovery of skills. It proposed that skills could be found at a path like `/.well-known/skills` on a domain. Qu thought it was a great idea, and since he maintains `npx skills`, a popular installer, he implemented it right away. In parallel, he watched the proposal move up the official spec progression.